The requirement for Claude Platform user profiles has four cases, sorted by whom the Claude API requests serve. A user profile is the record that lets Anthropic tell one end customer's requests apart from yours and from other customers'.

- End customers to whom you give zero data retention (ZDR) on certain models: required.
- End customers who use an Anthropic program through your platform: required.
- Any other end customers: required if Anthropic has told you that your platform must use user profiles.
- Your own usage: not needed.